`bundles.update` in the Python SDK replaces the instructions of a Claude Tag Bundle, which is a named set of access that Claude uses in Slack. It takes the Bundle's `capp_` ID and new text that follows the rules for Bundle instructions. The returned Bundle exposes its text as `bundle.instructions`. The Claude Tag API is in beta and available only to Claude Enterprise organizations.

```python
client = anthropic.Anthropic()

bundle = client.beta.organization.claude_tag.bundles.update(
    "capp_011CZkZjLP1cWxj5EtMmdgbq",
    instructions="Look for an open issue before you file one.",
)

print(bundle.instructions)
```